**Who does what when a tunnel credential is retired**

An Owner in claude.ai and the deploying engineer split the work of retiring the credential used to set up a Claude Enterprise MCP tunnel's certificates. The engineer's share sits in the middle: printing the certificate authority (CA) fingerprint for every install. Before that, the Owner opens the tunnel's page and revokes the token under **Setup tokens** if nobody has done so yet. Afterward, the Owner holds the printed values against the **Certificates** list. Every setup token gets its own pass, and none of this applies when the tunnel never had a setup token.